During a weekend sale, the operations lead of a clothing brand has four concerns at once. He wants to watch money coming in, find out why one customer's transaction went wrong, keep an eye on settlements, and judge how the business is doing overall.

His brand uses Cashfree, and the Cashfree connector's listing on the Claude marketplace names each of these jobs. It gives tracking live payment flows, debugging transactions, managing settlements and analyzing business performance as tasks that Claude can handle through the connector. In the listing's own words, Claude becomes "your unified AI-powered Cashfree assistant for every payments-related task".

He starts by connecting Claude with Cashfree, using "Add to Claude" at claude.com/marketplace/plugins/cashfree. From there the work happens through natural conversation, so the question about the troubled transaction and the question about settlements go to the same assistant instead of to separate dashboards.